**Claude Fable 5.1 and Claude Mythos 5.1: what cached input costs**

Both models launched on September 1, 2026 with prompt cache reads, meaning input tokens read back from the prompt cache, priced at $0.25 USD per million tokens. Their base input price was $10 USD per million tokens, so a read cost 0.025x that rate. Only reads became cheaper; cache write prices were unchanged. The $0.25 figure is specific to Claude Fable 5.1 and Claude Mythos 5.1, since the price of a cache read differs by model.